**Removal of `/tag` and `/vim` from Claude Code**

`/tag` and `/vim` were slash commands in Claude Code, Anthropic's agentic coding tool, until version 2.1.92 removed both of them. Vim mode itself remained available after `/vim` was dropped. The changelog for that release directs users to toggle it through `/config` → Editor mode instead.